The Implementation Guide for HIPAA Entities, published on the Anthropic Trust Center, is the authoritative list of features that a Business Associate Agreement (BAA) covers under the unified HIPAA configuration on Claude Enterprise plans. Process protected health information (PHI) only with features marked as covered. Coverage also depends on the version of your BAA: chat and Cowork (local mode) need a BAA accepted after December 2, 2025.